Creating files and running code in Claude can fall under an Enterprise organization's Business Associate Agreement (BAA) once an Owner turns on file creation and code execution, yet network access and external websites remain uncovered. New artifacts are likewise uncovered, while legacy artifacts created in a chat and classic projects used in chat qualify. Voice, web search, and Research count as part of chat, which is covered when HIPAA is enabled and the BAA was accepted after December 2, 2025. These are the rules of the unified HIPAA configuration.